A skilled employee facing an unfamiliar project sizes up the task, picks suitable tools, tries an approach, checks the outcome and changes strategy when necessary. AI agents work in much the same way, according to "Building Effective AI Agents," a guide from Anthropic. The guide sets this against traditional automation, which depends on rigid scripts written beforehand and needs each step to be mapped out before it runs.